A technical writer named Hana has improved Model Context Protocol (MCP) documentation for a long stretch and keeps waiting for somebody to put her name forward for a project role. Nobody has, and she wonders whether proposing herself is allowed.

It is. On the MCP contributor ladder, a person may nominate themselves or be nominated by a sponsor. Self-nomination does not remove the sponsorship requirement, however: Hana still needs the sponsors that her target role requires. For Member, the role for established and active contributors, that means 2 Members or Maintainers from different organizations, or 1 Core Maintainer or Lead Maintainer. Hana can open the issue herself in the specification repository (github.com/modelcontextprotocol/modelcontextprotocol) with the nomination template and links to her contributions. Her sponsors then confirm their support in that thread.